**Q: AppFolio Realm-X for Claude is read-only, right? It looks things up but can't do anything?**

No, its listing in the Claude marketplace describes more than lookups. According to that listing, the AppFolio Realm-X connector, which links Claude to AppFolio, lets Claude drive actions in AppFolio across four areas: leasing, maintenance, accounting, and communications. Data analysis, reports and presentations are part of the description too, but they sit alongside these actions and alongside workflows that users build and trigger to run in AppFolio. The listing adds that the user's AppFolio user permissions securely govern all activity, which includes the actions taken in those four areas.